**Planning note: one prompt, several workspaces and platforms**

A team sends the same long system prompt to Claude from a staging workspace and a production workspace, and it is weighing a second cloud platform. Prompt caching lets the API resume from a stored prompt prefix instead of processing it again. How far a stored prefix reaches depends on the platform.

| Platform | Cache boundary |
|---|---|
| Claude API | Organization and workspace |
| Claude Platform on AWS | Organization and workspace |
| Microsoft Foundry | Organization and workspace |
| Amazon Bedrock | Organization only |
| Claude Models on Google Cloud (Google managed) | Organization only |

On the first three platforms, staging traffic does not warm the production cache, because every workspace builds a cache of its own. On all five, two organizations never use each other's entries, even when their prompts match word for word.

Being inside the right boundary is necessary for a hit but not sufficient. The prompt has to be 100 percent identical, in both text and images, up to and including the block that carries `cache_control`. Where breakpoints are set explicitly on content blocks, those markers also have to sit in the same positions on every call.

Cache lifetime need not drive the platform choice. Entries last 5 minutes by default, and every platform that supports prompt caching also offers a 1-hour duration at additional cost:

```json
"cache_control": {
  "type": "ephemeral",
  "ttl": "1h"
}
```

A cold cache in a new workspace affects cost and processing time but leaves the answers alone. Caching plays no part in generating output tokens, so the response is the one Claude would have returned with caching unused.